Priya, a backend engineer at a logistics firm, has been asked to scope her team's first Model Context Protocol (MCP) integration. Her draft plan budgets time for two builds: an MCP client and an MCP server. A colleague wonders whether both are really needed.

Usually they are not. In real-world MCP projects, a developer typically implements either an MCP client or an MCP server, not both. The choice follows from the goal. A team that wants to distribute its service to other developers builds an MCP server. A team that wants to connect to existing third-party MCP servers builds an MCP client.

Priya's plan came from a teaching example: the CLI chatbot in the Claude Academy course "Claude with Amazon Bedrock" implements both sides in one codebase, but purely for educational purposes. For her own project, she should identify which goal she has and plan for that side.